**Auto mode and clarifying questions in Claude Code**

Auto mode in Claude Code affects more than permission prompts: it also nudges Claude to keep working without stopping for clarifying questions. This applies with the models that auto mode supports, which are Claude Opus 4.6 or later, Sonnet 4.6 or later, Haiku 5.5, and the Fable models. Claude still asks when your prompt or a skill explicitly relies on it. If you want stronger autonomous behavior in a permission mode that still prompts you, set the Proactive output style instead.